**Q: Do variable groups in Zoom Contact Center come under the same classic scopes as variables, or different ones?**

They share the same pair of classic OAuth scopes. The Zoom plugin for Claude's `classic-scopes.md` reference describes `contact_center_variable:read:admin` as "View all contact center variable information" and associates it with Get a variable, List variables, Get a variable group and List variable groups.

For changes, `contact_center_variable:write:admin` ("Manage all contact center variable information") is associated with six APIs: Create a variable, Update a variable, Delete a variable, Create a variable group, Update a variable group and Delete a variable group.